**A runner that refuses to start over capacity or git version**

A Claude Code self-hosted runner won't start with Anthropic-managed git if its capacity isn't `1` or its git predates 2.32. The git floor exists because earlier versions disregard the configuration the runner creates for each session. The setting `--capacity 1` is the default and means one session per runner process, so parallel work comes from additional replicas. Claude Code itself must be v2.1.267 or newer. All three are prerequisites of the Anthropic git proxy flag, `--use-anthropic-git-proxy`, in self-hosted environments, which Team and Enterprise plans have in public beta.